**Worked example: a Linux bot that joins a Zoom Video SDK session and starts cloud recording**

This example combines two patterns from the architecture guide in the partner-built Zoom plugin's video-sdk skill: session join and cloud recording.

Joining comes first. `CreateZoomVideoSDKObj()` yields the SDK singleton, and `sdk->addListener(new MyDelegate())` registers the delegate, the object that receives SDK events as callbacks. The bot then describes the session in a `ZoomVideoSDKSessionContext`. These are the fields and values in the plugin's example:

| Field | Example value |
|---|---|
| `sessionName` | `"my-session"` |
| `userName` | `"Linux Bot"` |
| `token` (a JWT) | `"jwt-token"` |
| `audioOption.connect` | `true` |
| `audioOption.mute` | `false` |
| `videoOption.localVideoOn` | `false` |
| `virtualAudioSpeaker` (headless setups) | `new VirtualSpeaker()` |

With the context filled in, `sdk->joinSession(ctx)` returns an `IZoomVideoSDKSession*`.

Recording goes through a helper obtained from the same `sdk` object. The bot fetches the `IZoomVideoSDKRecordingHelper`, checks its permissions, and starts only when the check reports success:

```cpp
IZoomVideoSDKRecordingHelper* rec = sdk->getRecordingHelper();

if (rec->canStartRecording() == ZoomVideoSDKErrors_Success) {
    rec->startCloudRecording();
}
```

If `canStartRecording()` returns any other value, this code never reaches `startCloudRecording()`.

To learn whether recording has begun, the bot listens in its delegate. It overrides `onCloudRecordingStatus`, which takes a `RecordingStatus` and an `IZoomVideoSDKRecordingConsentHandler*`, and tests for `Recording_Start`:

```cpp
void onCloudRecordingStatus(RecordingStatus status, 
                            IZoomVideoSDKRecordingConsentHandler* handler) override {
    if (status == Recording_Start) {
        printf("Recording started\n");
    }
}
```